Claude Console organizations have no Security posture data in the Compliance API, and neither do organizations on a plan other than Claude Enterprise. Security posture is the claude.ai page that compares Claude settings with Anthropic's recommended security controls. For these organizations both routes are closed. The Activity Feed records no Security posture activities for them, and a request to the Security posture results endpoint returns 404.